A coordinator in the Claude Managed Agents beta may hand work to an agent that the developer never put on its roster. On the `multiagent_20261001` type this is permitted from the start: the coordinator can define an agent on its own and delegate to it. Two defaults combine to allow it. The `subagents` setting starts out enabled, and so does the option inside it that covers self-defined agents, `subagents.inline_agents`.